**`tool_result` as the sole channel for untrusted files**

`tool_result` is a content block type in a Claude conversation, and it has a specific role in the preserved thinking rules for secrets and untrusted text, which cover models such as Claude Mythos 5.2 and Claude Sonnet 5.6. Any file that your user wouldn't expect Claude to trust is sent in this block and nowhere else in the request. The test is the user's expectation of trust.